Worried that the conversation will vanish once a big job finishes, a developer at a board game publisher wrote a script that races to copy it out. In that job, one agent sends rulebook chapters to many other agents and merges the inconsistencies they find.

The race is unnecessary. The job uses dynamic workflows, the beta feature of Claude Managed Agents in which an agent writes a program to run many agents. Managed Agents sessions are stateful resources, so their transcripts persist until you delete them, and that includes sessions that use dynamic workflows.

She can come back to the transcript after the workflow run has ended. The reverse also holds: a transcript she no longer wants stays until she deletes it. For data handling, Managed Agents is not eligible for zero data retention (ZDR), except for self-hosted Managed Agents under Legacy ZDR.